Claude crunches monthly sales numbers for a small chain of pet shops by running code. The owner's nephew, who maintains the integration, wants a run log with what the program printed, any error text, its exit status and which files it produced. Until now he has asked Claude to describe all that in prose.

The beta Claude Messages API returns these details as fields. When the code execution tool's `code_execution_tool_result` block contains a `code_execution_result`, that block has `stdout` (string), `stderr` (string) and `return_code` (number). It also has `content`, an array of `code_execution_output` blocks, each carrying a `file_id` string. His log can read them directly, as in this Python on the parsed `code_execution_result`:

```python
log = {
    "stdout": result["stdout"],
    "stderr": result["stderr"],
    "return_code": result["return_code"],
    "files": [o["file_id"] for o in result["content"]],
}
```